An error on every call you make to set up customer-owned storage has three possible causes to rule out: your organization lacks access to Enterprise Frontier Safeguards (in beta), the beta header wasn't sent, or your access token doesn't have the `org:admin` scope. These apply to the Admin API's External Storage setup requests. For attach and detach, a forgotten header shows up as a different complaint, that `inference_data_privacy` isn't a valid field. The Anthropic account team handles that complaint when you already have access and are sending the header.